**Q: I just inherited admin duties for our Claude Enterprise account, and the billing explanations I've read seem to contradict each other. Which one applies to us?**

They can all be right, because Claude Enterprise billing varies along two lines. The first is whether your plan is self-serve or sales-assisted. The second is whether your organization uses the current single Enterprise seat or one of the legacy seat types (Chat and Chat + Claude Code seats, or Standard and Premium seats). You need both answers before you can tell which billing rules cover you. If you don't know your plan type, ask the person who originally set up the Enterprise account, or contact your Anthropic account manager.